**client.files.upload() in the Anthropic Python SDK**

`client.files.upload()` sends a file to the Files API, the part of the Claude API that stores files. Its `file` argument takes a tuple of three items: the file's name, the open file object, and the format. The result's `id` attribute holds the file ID, the short identifier that later requests send in place of the file.

```python
import anthropic

client = anthropic.Anthropic()

with open("handbook.pdf", "rb") as f:
    uploaded = client.files.upload(
        file=("handbook.pdf", f, "application/pdf"),  # name, file, format
    )

file_id = uploaded.id
```